Three salespeople at a furniture wholesaler added Claude to their four-way Slack chat with a manager to draft quotes together. Gabriel in finance asks whose budget pays for this and whether anything caps it.

That chat is a group DM, a Slack direct message among several people. When members add Claude Tag to one, Claude acts with its own service accounts, and the work bills to the organization's usage balance.

Two limits apply. The organization-wide spend limit caps group DM work along with channel work. The **Default spend limit**, the amount that applies to each channel without a limit of its own, also applies to each group DM. Gabriel can have an administrator check that amount at `claude.ai/admin-settings/usage/claude-tag` to see the limit on the sales team's chat.